**Case study in model selection: why Tidio chose Claude**

When Tidio, a customer service platform for e-commerce, evaluated AI models for its Lyro agent, its executives weighed several criteria. Anthropic's customer story records their reasoning. The judgments below are Tidio's own, drawn from its testing, and the story does not name the model versions compared.

The first criterion was fit with Tidio's system. CEO Tytus Gołas said that ChatGPT wasn't a good solution for the company, which needed something more sophisticated and developer-friendly that it could integrate. Of Claude he said, "We loved the quality, design, and attention to building a solution for SaaS creators."

Safety and reliability were Tidio's main concerns in picking an AI partner. CTO Marcin Gwizdała said that Claude followed instructions and adhered to prompts better than the alternatives Tidio tested. He also described two levels of protection working together: "Its built-in safety guardrails make it extremely difficult to jailbreak, and with our additional security layers, we're confident our Lyro agent won't generate harmful or inappropriate responses to customers." His confidence therefore rested on Tidio's own security layers as well as Claude's guardrails.

The decision made Tidio an early adopter. According to Anthropic, in mid-2023 the company, whose local market is Poland, became the second worldwide to release a conversational AI product powered by Claude.

Tidio also faced API capacity challenges after choosing Claude. It responded with a dynamic routing system that looks at performance metrics from the previous 30 minutes and automatically picks either Google Cloud's Vertex AI or the native Anthropic API.